**Which fields does each flagged message carry in a batched Claude moderation result? I'm designing a table to store them.**

Plan for three. Anthropic's Python batch moderation example prompts `claude-haiku-4-5-20251001` to return a `"violations"` array, and it describes each item with this template:

```
{
  "id": <message id>,
  "categories": [list of violated categories],
  "explanation": <Explanation of why there's a violation>
}
```

The `id` corresponds to the message's position in the submitted batch. The `categories` field is a list of the unsafe categories that were violated, and `explanation` says why the message counts as a violation. The message text is not one of the fields, so you retrieve it from your original list using the `id`.